Elena is used to coding assistants that pause and ask, "May I run this command?" Her team now has an agent tending its open GitHub pull requests, and she is trying to work out who should be on call to click "allow" when it stops to ask overnight.

With PR Steward in an Anthropic-hosted environment, she doesn't need to build that rota. PR Steward works on each pull request in a cloud session, and that session is started in auto mode, which has its own check, a model's judgment, for commands that no permission rule matches. When the session raises a request for permission, the request is denied.

For Elena this means that an action needing a permission prompt is turned down instead of being held for a teammate's approval. This behavior applies to sessions in an Anthropic-hosted environment.